**Where an admin sign-in leaves its traces: shell, active profile and disk**

Signing in to a Claude Console organization with the `ant` CLI and the `org:admin` scope, which permits managing the whole organization, changes state in three places. Each has its own reach and its own way of being reversed.

**The shell.** The procedure unsets `ANTHROPIC_API_KEY` and exports the access token as `ANTHROPIC_AUTH_TOKEN`. The unset is necessary because the SDK and the CLI use the key, not the token, while that variable is set. Afterward both send the exported token on every call from that shell, regardless of the active profile. These two changes are local to the one shell. Closing it reverses them. To keep the shell open, unset `ANTHROPIC_AUTH_TOKEN` and, if you use `ANTHROPIC_API_KEY`, set it again.

**The active profile.** `ant auth login --profile admin --admin` makes `admin` the CLI's active profile, and this setting is shared with your other shells. Clients there that rely on the active profile, `ant` included, can run as an admin until you switch back. With another profile available, reactivate the one that was active before, for example with `ant profile activate default`. With no other profile, `ant auth logout --all` is the way out: it revokes the tokens on the server and removes every profile and credential.

**The disk.** Switching profiles doesn't erase anything, so the `admin` profile's credential stays stored. If your next admin session won't need it, remove it:

```bash
ant auth logout --profile admin
```

That command revokes the profile's tokens on the server and deletes the credential.